**Counting outcomes in a message batch**

To see how many requests in a batch succeeded, errored, expired, were canceled or are still processing, read five counters on the batch object. In the Claude Cookbook's October 8, 2024 Message Batches API tutorial, a batch of four requests reported four processing and zero succeeded at each in-progress poll. It reported zero processing and four succeeded after ending. The counters are named `succeeded`, `errored`, `expired`, `canceled` and `processing`, and they sit under `request_counts`. This example uses the beta batch methods of the Anthropic Python SDK.

```python
import anthropic

client = anthropic.Anthropic()

# batch_id is the ID returned when the batch was created
batch = client.beta.messages.batches.retrieve(batch_id)
print(f"Succeeded: {batch.request_counts.succeeded}")
print(f"Errored: {batch.request_counts.errored}")
print(f"Processing: {batch.request_counts.processing}")
print(f"Canceled: {batch.request_counts.canceled}")
print(f"Expired: {batch.request_counts.expired}")
```